The Bonsai plugin for Claude, which links Claude to Bonsai's business tool for freelancers and consultants, lists six deletion tools and five read tools in the Claude marketplace. The deletion tools have names beginning with `destroy_`:

```
destroy_invoice
destroy_invoice_item
destroy_note
destroy_note_link
destroy_project_budget
destroy_task
```

Four of the read tools begin with `get_` and one begins with `list_`:

```
get_company
get_doc
get_note
get_task
list_board_groups
```